Arjun, a program manager, has to pick a handful of numbers for a quarterly review of the team's AI coding tool and does not know which ones to choose.

Anthropic offers a starting set of impact metrics for Claude Code in three groups. Time measures how quickly work ships: pull request (PR) cycle time from open to merge, and code review turnaround. Effort measures how much work each change takes: review iterations per PR, and review comments and rework per PR. Volume measures what freed-up capacity delivers: PRs per engineer, deployment frequency, and named bodies of work, meaning the specific backlog items shipped with the freed capacity. The named work adds a qualitative view beside the counts. Anthropic calls these directional reference points, not rules, so Arjun can adapt them to his team.